**Q: Two token requests just arrived carrying the identical grant from a self-hosted Claude Managed Agents deployment. It hasn't expired. Honor the second one?**

Reject it. A workload authorization grant, the JWT that the deployment signs to obtain an access token, is valid only when its `jti` is new, and the second request repeats a `jti` that your authorization server has already seen.

Two neighboring claims need checking too: `aud` must hold your authorization server's own issuer URL, and `exp` must not have passed. An unexpired grant still fails if either `aud` or `jti` is wrong. Run all three checks on every request, alongside the signature, `typ`, agent, `resource`, and `scope` checks.